Microsoft Foundry users migrating Messages API code to Claude Opus 5.6 create a deployment hosted on Anthropic, no matter which model they ran before. Amazon Bedrock users, also from any starting model, check their endpoint and regional prefix. The Google Cloud step is narrower. It covers calls made through Claude Models on Google Cloud (Google managed) by code leaving Claude Opus 4.6, 4.5, or 4.1, and the step is to use a global or multi-region endpoint.